Marta runs a small catering business and uses the Claude app to draft menus and supplier emails. After a busy season, her history is cluttered: a few chats have titles that no longer describe them, one was started by mistake, and a dozen are leftovers from finished events. She wants to know what she can tidy up.

The Claude app covers all three cases. A single conversation can be renamed or deleted: Marta opens it, clicks its name at the top of the screen, and picks "Rename" or "Delete". For the dozen leftovers, she can remove them together. She hovers over the left side of the window, selects "View all" to reach Recents, hovers over each unwanted conversation to check its selection box, and clicks "Delete Selected".